Security Center is the heading at the top of the claude.ai page that compares an organization's Claude settings with Anthropic's recommended security controls. The sidebar uses a different label for it. To reach the page, open Organization settings in claude.ai and choose the item named Security posture. The two names refer to the same page, one as the navigation entry and the other as the title shown after it opens.